A car-wash chain's kiosk software keeps a lookup table of the fixed tokens that each model adds when Claude is given functions. Five rows are blank, and the developer needs exact values.

The value is the size of the special system prompt that the Claude API automatically includes when `tools` are used. It varies with the model and the `tool_choice` setting, and the five models fall into two groups:

* Claude Opus 4.6 and Claude Sonnet 4.6: 497 tokens for `auto` or `none`, 589 tokens for `any` or `tool`.
* Claude Opus 4.5, Claude Haiku 4.5, and Claude Sonnet 4.5: 496 tokens for `auto` or `none`, 588 tokens for `any` or `tool`.

The Claude Sonnet 4.5 row needs a note, because that model is retired except on Amazon Bedrock (bedrock-runtime). All the counts assume that at least one tool is provided.